After an employee departs a Claude Enterprise organization, an administrator can still see which plugins that person owned. Passing their `user_`-prefixed ID as `owner_user_id` to the Plugins API call `GET /v1/organizations/plugins` does it. A mistyped ID raises no error: one that matches nothing in the organization just yields an empty page, and `marketplace_id` behaves the same way. For a broader split between organization-owned and member-owned plugins, set `owner_type` to `organization` or `user`. Every filter on the request, date bounds included, is joined with AND.